**`enabled` in the browser toolset's `configs`**

`enabled` decides whether a member tool of the Claude API's browser use tool (`browser_toolset_20260801`) is offered to Claude. It is set under the member's name in the entry's `configs` object. Its default is `true` for most members and `false` for the four optional ones: `file_upload`, `javascript_exec`, `read_console` and `read_network`.

```json
{
  "type": "browser_toolset_20260801",
  "configs": {
    "read_network": { "enabled": true }
  }
}
```

This entry adds `read_network` to the 27 members that are on by default.